`--permission-mode` is a Claude Code CLI flag that sets a permission baseline for a whole session, including a non-interactive run started with `claude -p`. It accepts a mode name such as `auto`, `dontAsk`, or `acceptEdits`. The flag is an alternative to `--allowedTools`, which pre-approves individual tools that you list by name. This command applies lint fixes with `acceptEdits` as the baseline:

```bash
claude -p "Apply the lint fixes" --permission-mode acceptEdits
```